**A refusal handler that misses some refusals**

Detecting refusals by testing whether a category is present lets some slip through. The Claude API can decline a request without matching it to any named category, and resending the request in hope of a reason gains nothing, since the result is the same on a retry. The dependable signal is `stop_reason` with the value `refusal`, paired with a user-facing message that the developer supplies. In these uncategorized cases, the two fields that come back `null` are `category` and `explanation`.